"Abort after 60 seconds of silence" seemed a safe rule to the developer of an audiobook chapter-summary tool that streams from the Claude API. Yet one test case in his eval has held its worker since lunch, and the rule never triggered.

A hung streaming connection can emit keepalives indefinitely. Those small signals count as activity, which defeats an inactivity timer even though no answer is arriving. Only a hard wall-clock ceiling on total case time, independent of whether the stream looks alive, reclaims the worker slot.

What happens afterward matters too. When the ceiling fires, the harness writes the attempt to `errors.jsonl`, the sidecar file for attempts that produced no scorable output, with the failure class timeout. It never gets a zero, since that would score a plumbing problem as a model failure.